# How to test that thinking survives Claude API compaction

Compaction (beta) replaces older turns with a block holding an API-written summary. On models with preserved thinking, a prefix check validates returned thinking blocks against the conversation that produced them. The compaction response gives no verdict on thinking in the turns you keep; the verdict comes with the first request after the swap, so the test has to send that request.

**1. Pick the model.** Use one that runs the prefix check, at every step. A model unable to read a thinking block discards it without an error, which weakens the test. Claude Fable 5.1 (`claude-fable-5-1`) was the first model to check sent-back thinking against the conversation.

**2. Configure strict checking.** The `prefix_mismatch_behavior` setting needs its own beta header alongside the compaction header. In Python:

```python
MODEL = "claude-fable-5-1"
BETAS = ["compact-2026-09-04", "thinking-binding-controls-2026-08-01"]
THINKING = {
    "type": "adaptive",
    "block_binding": {"prefix_mismatch_behavior": "error"},
}
```

**3. Hold a short conversation** with thinking on.

**4. Compact the older turns.** Leave out at least one turn that contains a thinking block, so that it is kept.

**5. Send the follow-up request.** Order the messages as compaction block, kept turn, new `user` message, and use the `THINKING` setting above.

**6. Interpret the outcome.** A 200 response with nothing in `input_transformations` means every thinking block passed and none was dropped. A 400 error stating that the block is bound to a different conversation means one failed, and the error message opens with the path of the first block that did.